Exception classes in the `anthropic` Python package each stand for one kind of Claude API failure:

- `anthropic.BadRequestError`: a bad request, with details in `e.message`.
- `anthropic.AuthenticationError`: an invalid API key.
- `anthropic.PermissionDeniedError`: a key that lacks required permissions.
- `anthropic.NotFoundError`: an invalid model or endpoint.
- `anthropic.RateLimitError`: the request was rate limited.
- `anthropic.APIStatusError`: a general API status error.
- `anthropic.APIConnectionError`: a network error.

```python
try:
    response = client.messages.create(...)
except anthropic.BadRequestError as e:
    print(f"Bad request: {e.message}")
except anthropic.NotFoundError:
    print("Invalid model or endpoint")
```